# Design note: an Inference hooks server focused on files

**Context.** Inference hooks let a Claude Enterprise organization route content to its AI security server for an allow or deny verdict before Claude processes it. This note covers a server whose main job is file checks (beta), which arrive as file frames, one verdict request per covered file.

**Keep a prompt handler.** Two mechanisms send only a prompt: **Test connection**, and the recovery checks that run after the circuit breaker trips. A server that ignores prompts fails to answer recovery, which leaves the breaker tripped until someone turns **Enforce verdicts** back on.

**Size the prompt timeout anyway.** Both mechanisms use **Prompt verdict timeout (ms)**, so the field can be edited even with **Check prompts and tool calls** off. It accepts 1 to 10,000ms and defaults to 5,000ms. It appears beneath that switch, or under **Failure handling** on pages without the switch. Because it measures the full exchange and treats a late answer as an unreachable server, the right value is the lowest one the handler meets reliably. File frames run on a separate timeout.

**Choose how new file rules are trialed.** There are two options.

- Shadow mode delivers live traffic while a deny blocks nothing. It cannot be limited to files, so any blocking of prompts and tool calls pauses too.
- Log-only handling keeps the current **Mode**. The server answers `allow` to each file frame and records the verdict it would have returned. Prompt and tool call blocking continues, but failed file frames count toward the circuit breaker, and a trip stops prompt checks along with file checks.

A server that already enforces prompt rules, and must keep doing so during the trial, uses log-only handling.